**Output of PagerDuty Pre-Commit Risk Score**

The PagerDuty Pre-Commit Risk Score plugin, which compares uncommitted code changes with PagerDuty incident history, returns its findings as a structured risk assessment. The assessment has four parts: a score on a 0-5 scale, incident context, structural risk signals, and actionable recommendations. A developer gets it by running the plugin's `/risk-score` command.